Supporting diverse user personas is the purpose for which the app development platform Lovable evaluates and implements large language models (LLMs) in production, and velocity and code quality are the customer outcomes it pursues when developing with Claude. Those practices, along with what the company measures in terms of performance, are listed topics of the Anthropic and Lovable webinar "Building for production ready use-cases: How Lovable scales with Claude".